# Decision guide: which tools apply after a compaction in the Claude API?

In the beta Messages API, a `compaction` content block is a summary that takes the place of the messages it covers. Besides `content` (summary text or null) and `encrypted_content`, it has two optional fields, `signature` and `tool_changes`. This guide concerns `tool_changes` under the compact-2026-09-04 beta.

**Does the returned block have `tool_changes`?**

*Yes.* The array lists `tool_addition` and `tool_removal` blocks. Starting from the request's `tools`, they lead to the tool set in effect when the summarized messages end. Return the block without edits. Do not replace the array with `null` or `[]`, because either value is read as absent.

*No.* The server leaves the field out, and never returns an empty array, for one of two reasons: no tool block occurred in the summarized messages, or the changes were not recorded by the server. In both cases the request's `tools` are what applies after the summary.

**If it is absent, does your application still need the tool changes?**

*Yes.* Send them yourself in a message with `role: "system"` positioned after the compaction block.

*No.* Send the block back unchanged and rely on `tools`.

**If it is present, what does an addition tell you?**

A `tool_addition` entry reports a tool the compacted range made available. Inspect `tool.type` to see how it is described:

- `tool_reference`: a pointer to one tool by the name the model uses.
- `mcp_tool_reference`: a pointer to one MCP tool.
- `mcp_toolset_reference`: a pointer to an MCP server's whole toolset.
- `tool_definition`: the definition itself, by value, as in effect at the end of the range.

Whichever form appears, reading it is fine, but the entry goes back unchanged.